**How to get past a length limit error in a Claude chat**

A length limit error in Claude reads: "Your message will exceed the length limit for this chat. Try attaching fewer or smaller files or starting a new conversation." It means that the message is longer than the maximum input length allowed, and it has to be shortened before it can be sent.

**First, know what Claude may already be handling.** On paid plans with code execution enabled, Claude manages long conversations automatically. As the chat approaches its context limits, Claude summarizes the earlier messages. The full chat history is preserved, so Claude can still refer to it after summarization. Most users with this setup seldom meet the error in normal use. It can still appear in rare cases, such as a very large first message.

**Then pick a way to reduce the input:**

1. **Split it.** Break the content into smaller chunks and process each one separately.
2. **Trim it yourself.** Summarize the material, or extract the key sections, before sending it to Claude.
3. **Let Claude narrow it down.** Use Claude first to identify which portions of the content are most relevant.
4. **Start over.** Begin a new conversation.

As an example, suppose you attach several long reports to your opening message and get the error. You could send one report at a time, or you could pull out only the chapters that bear on your question and send those. Both approaches follow the error's own advice to attach fewer or smaller files.